**I want telemetry for Claude Code and our Agent SDK app. Do I follow the Claude API's OpenTelemetry tracing guide?**

*Someone also asked me about Cowork.*

Use the product-specific guides instead. OpenTelemetry tracing for the Claude API and the Anthropic SDK covers Messages API requests, tool uses, and Managed Agents sessions. The three products you named each have a monitoring guide of their own:

- **Claude Code:** Claude Code monitoring, at https://code.claude.com/docs/en/monitoring-usage
- **Agent SDK:** Agent SDK observability, at https://code.claude.com/docs/en/agent-sdk/observability
- **Cowork:** Cowork activity monitoring with OpenTelemetry, on support.claude.com

Keep the similar names apart: "SDK tracing" for the Claude API refers to the Anthropic SDK, while the Agent SDK is handled under Agent SDK observability.